As a freelance web developer, Lucía watches her Claude Code limits closely near deadlines. She would like to think aloud and speak long, detailed prompts, but she has kept typing because she assumes that converting speech to text eats into her allowance.

That assumption is wrong for voice dictation, the Claude Code feature that transcribes speech live into the prompt input. The transcription does not consume Claude messages or tokens, and it does not count toward the limits shown in `/usage`. This applies to the step that turns her audio into text.

Lucía can enable dictation with `/voice`, hold `Space` while she speaks, and release it to finalize the text. The feature requires a Claude.ai account and a local microphone, and the audio is streamed to Anthropic's servers for transcription.